**Linking can't be undone on your own**

Linking attaches a cloud account or project to the Anthropic organization that holds your user profiles, which attribute Claude requests to end customers. You have no way to unlink the account or project yourself afterward, so choose the organization with care before the first link. Zero data retention (ZDR) adds one more step: if you offer it to end customers, work out with your Anthropic account team how to separate traffic before anything is linked.